zoom-cobrowse-sdk, the Zoom Cobrowse SDK reference skill in the partner-built Zoom plugin of Anthropic's knowledge-work-plugins repository, is marked as not user-invocable in the front matter of its SKILL.md file. The same front matter lists six trigger phrases:

```yaml
user-invocable: false
triggers:
  - "cobrowse"
  - "co-browse"
  - "collaborative browsing"
  - "agent assist"
  - "customer support screen share"
  - "zoom cobrowse"
```

Two of these are spellings of the same word, with and without a hyphen, and only the last one names Zoom.